**Reporting labels versus enforcing them: same feature or different?**

*I keep seeing both "Compliance API" and "Inference hooks" next to Purview labels and can't tell which one I need.*

They do separate jobs. The Claude Compliance API returns the Microsoft Purview sensitivity labels that a file had at upload, through file metadata, chat messages, and the Activity Feed. That reporting is in beta for Claude Enterprise organizations, and it suits looking back at what members uploaded.

To allow or deny an upload according to its label, use label checks in Inference hooks. Pick the Compliance API when the question is which label a file carried, and pick label checks when you want the label to decide whether the upload is accepted.